**Four mistaken beliefs about access and attribution on Claude Platform**

**"Someone with the `billing` role can add the new accountant."**
In a Claude Console organization, user management belongs to `admin` alone. That role also carries what the others grant: Playground, Claude Code, API key management and billing management. A `billing` member has the Playground and billing, and can't manage users.

**"Any of the predefined Google Cloud roles should be enough to read spend."**
On Claude Models on Google Cloud (Anthropic managed), the usage and cost analytics endpoints (beta) and the legacy usage report are called with Google Cloud credentials through the organization-level base URL. Just one predefined role grants their permissions: `roles/claude.admin`.

**"Finer is better, so each employee of a customer should have a user profile."**
A user profile is the Claude API record that attributes requests to an end customer. A customer company gets a single profile whatever its headcount. The choice to make is `access_type`: `"passthrough"` when the company buys API access from you, or nothing at all when it uses your product, because `application` is the default.

**"The `anthropic-user-profile-id` header works everywhere."**
Amazon Bedrock expects the ID in the request body, as a top-level `user_profile_id` field. Send it only to the Bedrock models and endpoints that take it, since others can answer with a 400. Bedrock has no profile endpoints of its own, so create the profiles in a Claude API organization (or one on Claude Platform on AWS) and link your AWS account to it before sending an ID.